One model separates two nearly identical support lists for adaptive thinking, the mode in which Claude sets its own reasoning length. Claude Haiku 5.5, four Claude Sonnet versions (5.6, 5.5, 5, 4.6), six Claude Opus versions (5.6, 5.5, 5, 4.8, 4.7, 4.6), three Claude Mythos versions (5.2, 5.1, 5), and three Claude Fable versions (5.2, 5.1, 5) appear on both. Claude Mythos Preview is on the list for the Claude API and absent from the one for Claude Models on Google Cloud (Anthropic managed).